**GitLab's Path to Claude-Powered Duo Features, Stage by Stage**

Anthropic's customer story on GitLab, the DevSecOps platform, traces the company's adoption of generative AI without attaching dates to the stages.

**Setting out.** As GitLab began to integrate generative AI, it recognized that collaborating with an AI company like Anthropic would be the most effective approach.

**Hitting its stride.** The story says GitLab hit its stride when more advanced AI models became available.

**AI across the platform.** By the time of the story, AI was integrated throughout GitLab. One feature area was generative coding, and another was interactive chat. The platform also offered planning summarization, along with features that explain software vulnerabilities and remediate them.

**The models behind Duo.** For its AI-powered Duo features, GitLab selected Claude 3 models. Their performance was one ground for the decision, and the fully featured developer experience was the other.

**The working relationship.** GitLab values Anthropic's commitment to transparency and privacy. Taylor McCaslin, Group Manager of Product, Data Science AI/ML at GitLab, said: "Anthropic shares our values of privacy and transparency and are straightforward to work with. That's especially important for us as an enterprise organization that builds reliable software."

**Looking ahead.** The story describes Claude as powering key Duo features and providing a foundation for GitLab to explore future use cases.